# Questions and answers: token limits and inline keys on Anthropic federation issuers

**Where can Terraform read these settings?**
The Anthropic Terraform provider, published as `anthropics/anthropic` and in public beta, has a data source called `anthropic_federation_issuers`. It lists federation issuers in `items`, a read-only Attributes List, and the attributes below belong to each item.

**How long may an assertion last?**
An assertion is a JSON Web Token (JWT) presented for exchange. The issuer's `max_jwt_lifetime_seconds` sets the maximum allowed gap from the `iat` (issued-at) claim to the `exp` (expiry) claim. Values run from 1 to 176400 seconds, which is up to 49 hours. If the value were 3600, for example, `exp` could fall at most one hour after `iat`.

**Can a token leave out `iat`?**
No. Assertions must carry both `iat` and `exp`, and a missing `iat` is rejected.

**What does `check_jti` report?**
This Boolean shows whether the jwt-bearer exchange enforces JTI single-use for tokens from the issuer. Single-use enforcement is replay protection.

**If `check_jti` is true, is every token protected against replay?**
No. The setting applies only to assertions that include a `jti` claim. Tokens lacking one are still accepted, and single-use is not enforced for them.

**Where do inline signing keys appear?**
They are in `jwks.inline`, whose single attribute is `keys`, a String holding inline JWK (JSON Web Key) objects.

**How are the token limits printed?**

```hcl
data "anthropic_federation_issuers" "current" {}

output "token_limits" {
  value = { for i in data.anthropic_federation_issuers.current.items : i.id => {
    check_jti    = i.check_jti
    max_lifetime = i.max_jwt_lifetime_seconds
  } }
}
```